**Keeping the corrections that finally made the comparison right**

After some back and forth in Claude Cowork, Ravi, a product marketer at a telehealth scheduling vendor, has a competitor comparison that he likes. He has six more rivals to cover and doesn't want to explain his slide layout and spreadsheet columns six more times.

He can turn the work into a skill of his own, a saved way of doing the task that runs with his standards from then on. First Ravi tells Claude his rules for the task, such as his deck template and his matrix columns. Then he sends:

```
Make what we've done in this task so far into a skill called /competitor-comparison.
```

He reviews the skill, and saves it if Claude hasn't already done so. The setup costs a few minutes of conversation, and afterwards `/competitor-comparison` carries his rules.